Carlos, a web QA tester, has two browsers connected to Claude Code, one for the staging storefront and one for his everyday browsing. His habit was to shut one down before each test so that Claude would act in the right place.

Claude in Chrome, which lets Claude perform browser actions, gained a browser choice in Claude Code 2.1.154, released May 28, 2026. There were two ways to pick the connected browser. Carlos could choose deliberately by running `/chrome` and then taking "Select browser…" from the menu. He could also choose in the chat, when a browser action ran while multiple browsers were connected.

Before a test pass, he ran `/chrome`, opened "Select browser…", and picked the staging browser, leaving the other one running.